**Windows and Mac on the same version, starting differently**

An IT administrator named Grace pins Claude Code at v2.1.230 for a team on a Team plan. The Mac users' sessions start with few prompts, while colleagues on native Windows are asked before most edits and commands.

The version floor differs by platform. Claude Code's built-in `auto` default, where a classifier model reviews actions, requires v2.1.228 or later on macOS, Linux and WSL, and v2.1.233 or later on native Windows. On earlier versions the built-in default is Manual mode. Her pinned version clears the first floor and misses the second.

Moving to v2.1.233 or later meets the requirement on every platform. Before v2.1.283, the `auto` default also applies only on Pro, Max, Ultra or Team plans in sessions that fetch feature flags.